**`reg-gap-analysis` vs. `policy-monitor` in the Claude for Legal privacy plugin: what's the difference?**

They deal with change coming from different directions. In the `privacy-legal` plugin, `/privacy-legal:reg-gap-analysis [regulation]` handles an incoming regulation: it diffs the new rule against your current policy and practice and produces a remediation plan.

`/privacy-legal:policy-monitor` handles internal drift, meaning practice moving away from written policy. It has two modes. The weekly sweep crawls outputs for that drift and drafts policy language updates, and it requires an outputs folder configured during setup. The other mode answers a direct query about a proposed new practice and works without that folder.